Organizers of a design conference give their attendee assistant the schedule as a link to a hosted file. A speaker cancels, someone uploads a new version at the same address, and ongoing chats on Claude Fable 5.2 start failing with 400 errors, though the request text is identical.

Claude Fable 5.2 has preserved thinking, so the Claude API runs a prefix check: `system`, `tools`, and earlier messages must match what each thinking block's signature recorded. Normally the check compares what you sent, not what Claude read. Fetched content is the exception. For a file sent by URL, the API compares what it fetched, so new contents behind an unchanged link count as a change.

On the Claude API, an MCP tool list is treated the same way, and MCP connector users must pin each server's tool list. The organizers should leave the linked file unchanged and announce cancellations in a new final message.